Priya, a second-year associate, has been handed a login to a seller's online document room and asked for a summary of what could hurt the deal. Her plan was to open each file and type notes into a blank memo.

This job, M&A data room diligence, is a legal use case for Claude Cowork. Claude reads the documents in a data room that Priya has connected, for example through the Box or Datasite connector. It flags the material issues and drafts the diligence summary, and every line of that summary carries a citation to the document it came from. Priya adds a connector for the room, gives Claude a folder holding her diligence request list and summary template, and asks it to read every document, flag the material issues, and draft the summary with a citation for each entry.